Sometimes a follow-up recorded in a past postmortem would have stopped the current incident from happening. The fictional e-commerce team in Anthropic's "Ship Your First Managed Agent" workshop wants such a case acknowledged in the new write-up, together with a link to the earlier incident. The duty is conditional and arises when the older follow-up would have prevented the present incident. It is the last of the rules in the workshop's postmortem conventions file, `memory-seed/postmortem-conventions.md`, in the GitHub repository anthropics/cwc-workshops.